**WebSearch limit in `-p` mode and the Agent SDK**

The WebSearch limit applies per turn, not per session, in Claude Code's non-interactive mode (`-p`) and in the Agent SDK. A turn lasts from a message you send until Claude finishes responding. The limit resets when you send the next message after that or start a new `claude -p` run, even with `--continue` or `--resume`. For more searches, raise `CLAUDE_CODE_MAX_WEB_SEARCHES_PER_SESSION` or set a refill rate with `CLAUDE_CODE_WEB_SEARCH_REFILLS_PER_HOUR`.